**Q: Zoom App. Which CSP and cookie settings?**

Two settings matter for an app running in Zoom's embedded browser, according to the Zoom Apps architecture reference in the partner-built Zoom plugin (Anthropic's knowledge-work-plugins repository). The app's Content Security Policy (CSP) must allow Zoom's domains as frame ancestors:

```
frame-ancestors zoom.us *.zoom.us
```

Cookies set by the app require these attributes:

```
SameSite=None; Secure
```

The reference lists both among the limitations of the embedded browser, which is the browser inside the Zoom client that loads a Zoom App's frontend. The CSP value covers `zoom.us` itself and the wildcard `*.zoom.us`.